**Q: Feedback on my Agent Skill draft was "too hand-wavy." The facts are all correct, so what might the reviewer mean?**

Compare the draft with three core-quality checks on a Skill's wording.

**Consistent terminology throughout.** If a PDF input is a "field" in one paragraph, it shouldn't turn into a "box" in the next.

**Concrete examples, not abstract ones.** "Run `analyze_form.py` to extract fields" is concrete, whereas "process the input as appropriate" shows nothing.

**Workflows with clear steps.** Lay a process out as distinct actions:

```markdown
## Code review process

1. Analyze the code structure and organization
2. Check for potential bugs or edge cases
3. Suggest improvements for readability and maintainability
4. Verify adherence to project conventions
```

Verify all three before sharing the Skill.